`client.Beta.Sessions.Events.Send` submits events to a Claude Managed Agents session from the Anthropic Go SDK (beta namespace). Its `BetaSessionEventSendParams` argument holds an `Events` slice of union values. Setting `OfUserMessage` on an entry makes it a user message, and that message's `Content` slice carries the words in an `OfText` block.

```go
_, err := client.Beta.Sessions.Events.Send(ctx, session.ID, anthropic.BetaSessionEventSendParams{
    Events: []anthropic.BetaManagedAgentsEventParamsUnion{{
        OfUserMessage: &anthropic.BetaManagedAgentsUserMessageEventParams{
            Content: []anthropic.BetaManagedAgentsUserMessageEventParamsContentUnion{{
                OfText: &anthropic.BetaManagedAgentsTextBlockParam{
                    Text: "Summarize the repo README",
                },
            }},
        },
    }},
})
```